Once a server certificate passes its expiry date, it becomes a candidate cause for failures in an MCP tunnel on Claude Platform, a research preview feature. Anthropic connects to your tunnel proxy over inner TLS and can reject the certificate the proxy presents, so expiration is one of the things to rule out. The sign of such a rejection is a line in the proxy's logs that reads `tls handshake failed`.